A technical writer is building a Claude Code add-on that should act on whatever passage he has just highlighted in the conversation. So far his only approach is to copy the text and paste it back in by hand.

His add-on is a mod, a plugin that modifies deeper Claude Code behavior, and mods have a call for this. Claude Code 2.1.288, released on October 2, 2026, added it:

```
$.ui.selection()
```

The call returns the text that the user last selected in fullscreen mode. When the selection lies within one transcript row, it returns that row as well.

Two conditions shape his design. The selection it reports is one made in fullscreen mode, and the row is supplied only when the highlight stays inside a single transcript row, so his mod should cope with a highlight across several rows arriving without one.